**Q: I turned on prompt caching and suspect something is quietly breaking it. Also, my nightly jobs cost more than I'd like. Can the `claude-api` skill help with either?**

It addresses both as part of its Messages API material. On prompt caching, the skill covers three topics: designing prompts so the prefix stays stable, deciding where to place breakpoints, and auditing for silent invalidators. That audit is the one that matches your suspicion.

For the nightly work, the skill covers batch processing, which runs offline at 50 percent cost. The `claude-api` skill is an open-source Agent Skill bundled with Claude Code. It activates automatically when you add, modify, or tune prompt caching or batch in a file.